**An overview card for a project, including how full it is**

Kwame supports a research team that keeps adding material to a shared project. He tracks its contents in a hand-edited spreadsheet and would rather have his TypeScript Agent SDK app show the name, the document list and the remaining room.

The `project_info` method of the `Projects` tool returns all of this in one result: `name`, `description`, `instructions`, and a `docs` list whose entries have `path` and `created_at` (a string or `null`). The `files` and `sync_sources` arrays are optional. A `knowledge` object gives two numbers, `knowledge_size` and `max_knowledge_size`.

```typescript
function card(out: ProjectsOutput) {
  if (out.method !== "project_info") return;
  console.log(out.name, "-", out.description);
  for (const d of out.docs) console.log(d.path, d.created_at ?? "no date");
  console.log("files:", out.files?.length ?? 0);
  console.log(`${out.knowledge.knowledge_size} / ${out.knowledge.max_knowledge_size}`);
}
```